**A truncated token that nobody noticed at setup**

Half of a token gets pasted during setup, the request succeeds, and nothing complains. The trouble shows up only later, while a Claude Managed Agents (beta) session is running: an authentication or downstream error is emitted, and the session carries on working. The cause is how vaults, the stores that hold credentials for sessions, treat their input. They save any credential type as provided and leave it unvalidated until session runtime, so the emitted session errors are where a bad secret first becomes visible.